Sprint planning at a wedding-photography workflow startup has produced a card reading "redo Claude safety-data setup for each new studio." The startup was just approved to offer studios a bucket-based arrangement, and the card overstates the organization-level work.

For Enterprise Frontier Safeguards (EFS), in beta for companies offering it to customers, the standard organization setup happens once and has three steps:

1. Accept the terms.
2. Connect your bucket, where safety data is stored.
3. Create your workspaces.

Two platforms depart from this. On Amazon Bedrock, a separate guide, "Offer Enterprise Frontier Safeguards on Amazon Bedrock," covers applying and setting up EFS. On Claude Models on Google Cloud (Google managed), the Google Cloud setup steps for platforms replace the standard steps. The team should check which platform it calls Claude through before estimating the card.